A marketing team lead now receives dozens of AI-drafted pieces each week. Some colleagues check every line, others check nothing, and he wants a shared rule on what a person must look at first.

Anthropic's Enterprise AI Transformation Guide places this under quality standards, one of the four critical components of its AI governance framework. Quality standards specify review requirements and accuracy thresholds. They define when AI outputs require human verification and when they can proceed autonomously. To apply this, the team lead would write down what review is required, state the accuracy threshold that outputs must meet, and mark which outputs need a person's verification and which do not. The guide describes governance policies as balancing protection with productivity, enabling innovation while managing risk.